**Troubleshooting: push runs reach the Claude API, but pull-request runs do not match the federation rule**

*Setting.* A GitHub Actions workflow uses Workload Identity Federation (WIF), exchanging a GitHub identity token for an Anthropic access token. The federation rule, which selects the runs that may authenticate, is this one:

```json
{
  "name": "gha-main",
  "issuer_id": "fdis_...",
  "match": {
    "subject_prefix": "repo:your-org/your-repo:ref:refs/heads/main",
    "audience": "https://api.anthropic.com",
    "claims": { "repository_owner": "your-org" }
  },
  "target": { "type": "service_account", "service_account_id": "svac_..." },
  "workspace_id": "wrkspc_...",
  "oauth_scope": "workspace:developer",
  "token_lifetime_seconds": 600
}
```

*Check the audience first.* The rule expects `https://api.anthropic.com`, so the token step should request that value. With curl, call the runner's `ACTIONS_ID_TOKEN_REQUEST_URL`, send `ACTIONS_ID_TOKEN_REQUEST_TOKEN` as the bearer credential, and add the audience to the query string:

```bash
curl -sS -H "Authorization: Bearer $ACTIONS_ID_TOKEN_REQUEST_TOKEN" \
  "$ACTIONS_ID_TOKEN_REQUEST_URL&audience=https://api.anthropic.com" \
  | jq -r .value > /tmp/gha-jwt
```

In a JavaScript step that uses `actions/github-script@v8`, the audience is the argument to `core.getIDToken`:

```js
const fs = require('fs');
const token = await core.getIDToken('https://api.anthropic.com');
fs.writeFileSync('/tmp/gha-jwt', token);
```

*Then check the subject.* The last segment of the token's `sub` claim changes with the event: it can be `ref:...`, `environment:...` or `pull_request`. The rule above names the `ref:refs/heads/main` form, which a pull-request subject does not have.

*Resolution.* Decide whether you intend to trust those runs. If you do not, leave the rule unchanged, since it should stay as specific as the workload allows. Widen `subject_prefix` to `repo:your-org/your-repo:*` only when this rule has to match more than one event type from the repository, and pair the wildcard with a `claims.ref` constraint.